**Q: New to this. I have a limit reset in Claude, and I figured it only works once I've run out of usage. Do I have to hit the wall first? And if I click it too early, can I take it back?**

You don't have to reach a limit first. A limit reset, the offer that Claude occasionally gives eligible plans to restore usage, can be used at any point while it's available, including when you still have usage left. Taking it back isn't possible, though: once you use it, the action can't be undone. To decide when to use it, look in Settings > Usage, which shows the expiry date if your reset has one.